**Code review: a hand-written refusal retry that switches back too soon**

*Change under review.* A chat service calls the Claude API with Claude Sonnet 5.5 and handles refusals (declined requests) in its own code. When it detects a refusal, it resends the request to `claude-sonnet-5` with no fallback credit token. On the following user message, it sends the conversation to `claude-sonnet-5-5` again, because the model ID is a constant in the service's configuration.

*Comment 1: the pattern is missing its last step.* Handling a refusal in application code is a supported approach, and it has three parts: notice the refusal, send the request to a second model, and leave the conversation on that second model. This change implements the first two and skips the third.

*Comment 2: follow the model that answered.* After a fallback, later turns should go to whichever model produced the answer. Here that is Claude Sonnet 5. Please record the answering model for each conversation and use it for the `model` field on subsequent requests, in place of the constant.

*Comment 3: what happens to thinking on a return.* The author asked whether moving back to Claude Sonnet 5.5 would lose reasoning. When a conversation is back on the originally requested model, Claude reads the thinking of both models, the original and the fallback. Some model pairs are an exception: they work only on the cloud platforms that the Preserved thinking documentation lists, so check that list for the pair in use. The recommended default is still to remain on the answering model.

*Comment 4: `system` messages.* Claude Sonnet 5 doesn't support `system` messages inside `messages`. Leave them out of the retry, send no credit token, and keep them in the stored history.